Farah, a systems administrator at a publishing house, is setting up Claude for a new editorial tools team. She needs her provisioning script to attach an access secret to the team's setup and then show everything already attached.

Claude Tag bundles have a credentials resource for this. In the Anthropic TypeScript SDK it is `client.beta.organization.claudeTag.bundles.credentials`, part of the beta namespace. `create` adds a credential to a bundle by sending POST to `/v1/organizations/claude_tag/bundles/{bundle_id}/credentials`, and `list` sends GET to the same path. For these two methods the first argument is the bundle's ID, followed by the request parameters.

```typescript
const credential = await client.beta.organization.claudeTag.bundles.credentials.create(bundleID, { ...params });
const page = await client.beta.organization.claudeTag.bundles.credentials.list(bundleID, { ...params });
```

The first call returns a `BetaClaudeTagBundleCredential`, and the second returns a `BetaClaudeTagBundleCredentialsPageCursor`.